# Post-incident review: workflow runs continued after a "shutdown"

**System.** A research agent on Claude Managed Agents (beta), using the `multiagent_20261001` type (not available on Amazon Bedrock). Dynamic workflows, which let the agent run many agents in the background through a program it writes, were enabled with two predefined agents.

**Goal.** The team wanted no more workflow runs.

**First attempt.** A configuration script cleared unwanted keys by nulling them:

```json
{ "multiagent": { "type": "multiagent_20261001", "workflows": null } }
```

Sessions created afterward still started runs. In an update that keeps the type, `null` resets a setting to its default, and the default for `workflows` is enabled. The reset also reached everything inside the setting, so the stored `predefined_agents` list returned to its default. `subagents` was omitted from the request and kept its stored value.

**Second attempt.**

```json
{ "multiagent": { "type": "multiagent_20261001", "workflows": { "type": "disabled" } } }
```

This was the correct form. Sessions created after it had workflows off, and the setting remains off until a later update enables it. One long-lived session still had workflows available, because a session copies the setting when it is created and later edits to the agent don't alter it.

**Actions.**

1. The script now writes `{"type": "disabled"}` to turn off `workflows` or `subagents`. Both default to enabled, so `null` would turn either one on.
2. Re-enabling will send the full `predefined_agents` list. A setting sent with a different `type` replaces the stored one and its omitted fields take defaults, and any list that is sent replaces the stored list.
3. Validation now checks that every object sent has a `type`, and that an enabled `advisor` has a `model`.